Azure's half of the job is finished for a ski resort's snow-report writer: the App Service app has a managed identity, and the Microsoft Entra tenant has an app registration for the Claude API audience. Its developer asks what must exist on Anthropic's side before the app can trade its Entra token for access to Claude.

Workload Identity Federation needs three resources there:

- a **federation issuer**, which registers the tenant's Entra issuer URL;
- a **service account**, which the rule names as its target;
- a **federation rule**, which matches the token's claims.

One wizard creates all three. In the Claude Console, go to `platform.claude.com/keys/workload-identity`, click **Connect workload**, and select the **Microsoft Entra** tile. The same values apply when sent to the Admin API instead. One follow-up remains after the wizard: it sets the issuer's `max_jwt_lifetime_seconds` to `7500`, and managed identities need `86400`, which also lets a leaked Entra token stay exchangeable for longer.